An agricultural sensor company is porting its agent tooling from a Python prototype to a Go service, while the operations staff work from a terminal. Everyone needs the same answer: what is attached to this agent session?

Claude Managed Agents (beta, header `managed-agents-2026-04-01`) answers through `GET /v1/sessions/{session_id}/resources`, which lists a session's resources, such as mounted GitHub repositories, with their IDs. The call is spelled differently per language:

| Language or tool | Call |
| --- | --- |
| Python, TypeScript, Ruby | `client.beta.sessions.resources.list()` |
| Go, C# | `client.Beta.Sessions.Resources.List()` |
| Java, Rust | `client.beta().sessions().resources().list()` |
| PHP | `$client->beta->sessions->resources->list()` |
| CLI | `ant beta:sessions:resources list` |

The Go port therefore switches to the capitalized form, and the operations staff use the `ant` command. The resource IDs that come back are the values used for updates such as rotating a token.